**Q: In code review I was asked to spell out `workflows` in our Claude Managed Agents coordinator config. It uses `multiagent_20261001`, where that's already on by default, so isn't the line redundant?**

Your reviewer is following the recommended practice. It's true that on the `multiagent_20261001` type in Managed Agents (beta), dynamic workflows are enabled when you create the agent without `workflows`. The recommendation is still to write the `workflows` setting out explicitly in the agent config instead of leaning on the default.

While you're editing, confirm that you want the feature. If you do, the agent also needs a line in its `system` prompt saying when to start a workflow run. If you don't, the explicit value to write is `workflows: {"type": "disabled"}`.